**Opus 4.6 and Sonnet 4.6: `budget_tokens` is deprecated**

Opus 4.6 and Sonnet 4.6 treat `budget_tokens`, the Claude API's fixed token budget for extended thinking, as deprecated. It has not been removed on these two models, which sets them apart from Opus 4.7+ and Sonnet 5+, where it is removed and returns a 400. The mode to use on Opus 4.6 and Sonnet 4.6 is adaptive thinking, set in a TypeScript `client.messages.create` request with:

```typescript
thinking: { type: "adaptive" },
```